**Can a session consult an old memory store while saving everything new somewhere else?**

Yes, and that's the suggested move once a store has grown beyond its useful scope. In Claude Managed Agents (memory stores are in beta), attach two stores to the session: a fresh one for new content, and the original with `read_only` access. The agent reads from both but writes only to the new store.

Don't archive the original to get this effect, because an archived store can't be attached to new sessions. Note also that on Claude Platform on AWS and on Claude Models on Google Cloud (Anthropic managed), sessions on self-hosted environments can't use memory stores at all.